**An admin page shares port 8080 with the MCP endpoint**

Consider an internal host that serves `/mcp` and an admin page on the same port. Routing it through a Claude Enterprise MCP tunnel opens both, because exposure covers every path on that host and port. The audience is also wider than Claude: any process able to reach the proxy gets the same paths. The routing rule follows from this. Point routes only at MCP servers that require OAuth, adding their authorization server in cases where sign-in depends on it.